# How to Write the Sales-Conversation Sections of a Battlecard

The competitive-brief skill in Anthropic's marketing plugin (repository anthropics/knowledge-work-plugins) specifies a format for battlecards, which are one-page competitor references for sales and marketing teams. These steps cover the sections that prepare a seller to talk with prospects.

**Step 1: Fill in Our Differentiators.** List 3-5 specific ways your product or approach is different. Each entry has three parts: the differentiator, why it matters to the customer, and proof.

**Step 2: Build the Objection Handling table.** Pair each prospect statement with a response, starting from the skill's templates:

| If the prospect says... | Respond with... |
|---|---|
| "[Competitor] does X too" | "Here is how our approach differs..." |
| "[Competitor] is cheaper" | "Here is what that price difference gets you..." |
| "I've heard good things about [Competitor]" | "They are strong at X. Where we differ is..." |

**Step 3: Write Landmines to Set.** These are questions to ask prospects early that highlight your advantages. The skill offers three patterns:

- "How do you currently handle [area where competitor is weak]?"
- "How important is [capability you have that they lack]?"
- "Have you considered [risk that your product mitigates]?"

**Step 4: Write Landmines to Defuse.** Collect the questions that competitors might encourage prospects to ask you, and prepare a response to each.

**Step 5: Record Win/Loss Themes.** Note the common reasons deals are won against this competitor, the common reasons deals are lost to it, and which types of prospects favor the competitor versus you.